Proofpoint's integration with the Claude Compliance API combines security and governance for AI interactions. It protects sensitive data in prompts, responses, and files using DLP (data loss prevention), AI-aware classifiers, and Insider Threat signals. Activity is also captured and retained for eDiscovery, supervision, and compliance purposes. The controls stay consistent with those that protect the rest of the organization's tech stack. Prompts and responses reach the Compliance API only for Claude Enterprise; Claude Platform provides activity feed events without conversation content.